A cloud architect wants every storage-related rejection from his Workspace tooling routed to the team that runs storage. He began with a filter on codes that start with `storage_`, and some failures slipped past it.

On the Claude API's beta Update Workspace endpoint (`POST /v1/organizations/workspaces/{workspace_id}`), these HTTP 400 codes name storage and appear in `error.details.error_code`:

- `external_storage_not_available`
- `human_review_on_with_external_storage`
- `invalid_storage_arn`
- `storage_attach_limit_reached`
- `storage_capacity_reached`
- `storage_not_attachable`
- `storage_profile_mismatch`
- `storage_profile_still_required`
- `storage_verification_failed`
- `transcripts_storage_required`

Four of these ten do not begin with `storage_`, so an explicit list serves him better than a prefix match. One more storage code, `storage_changed_concurrently`, comes with HTTP 409 and falls outside any rule limited to status 400.